**Taking a workspace off a federation rule in the Claude API**

An administrator who wants to take a workspace off a federation rule cannot do it with an Admin API key, because the Claude API refuses that credential for this operation. The request needs an OAuth access token scoped to `org:admin`, which a workload identity federation rule can supply, or this command:

```
ant auth login --scope org:admin
```

With that token, the administrator sends `DELETE /v1/organizations/federation_rules/{federation_rule_id}/workspaces/{workspace_id}`. Among the beta Organization endpoints, this call is named Remove Federation Rule Workspace.